**I'm mocking the bucket registration response for tests. What does it contain?**

Registering an Amazon S3 bucket for customer-owned storage in Enterprise Frontier Safeguards (in beta) returns an External Storage, Anthropic's record of the bucket. A new record has `"type": "external_storage"`, the status `{"type": "pending_configuration"}` and a `setup_template_version` of `null`. It echoes the `display_name` and `provider_config` you sent, and it adds an `id` plus `created_at` and `updated_at` timestamps. Note that `status` is an object with a `type` field, not a plain string.

```json
{
  "type": "external_storage",
  "id": "estrg_01SDCCSbTxrXDpWc1phhtcfK",
  "display_name": "Claude retention",
  "provider_config": {
    "type": "aws",
    "account_id": "111122223333",
    "bucket_name": "acme-claude-retention",
    "region": "us-east-1"
  },
  "status": {
    "type": "pending_configuration"
  },
  "setup_template_version": null,
  "created_at": "2026-10-08T17:00:00Z",
  "updated_at": "2026-10-08T17:00:00Z"
}
```